In a notebook, a data scientist had been rerunning cells by hand: call Claude on Amazon Bedrock, run the requested tool, paste in the result, call again. He wants one Python function to do the whole exchange.

A `while` loop that watches the stop reason does it. The helpers are his own code: `chat` calls Claude and returns a dictionary with `"parts"`, `"text"` and `"stop_reason"`, `run_tools` executes the requested tools, the two `add_` functions append to the history, and `get_current_datetime_schema` describes his datetime tool.

```python
def run_conversation(messages):
    while True:
        result = chat(messages, tools=[get_current_datetime_schema])

        add_assistant_message(messages, result["parts"])
        print(result["text"])

        if result["stop_reason"] != "tool_use":
            break

        tool_result_parts = run_tools(result["parts"])
        add_user_message(messages, tool_result_parts)

    return messages
```

The function keeps calling Claude until it stops for a reason other than `"tool_use"`, then returns the full message history.